**Onboarding note: the scope of Claude refusal billing for new platform engineers**

Welcome to the team. Before you touch our cost tooling, learn where the billing rules for refusals and fallback apply. A refusal is a Claude model declining a request, and a fallback is a retry of that request on another model.

*One rule set everywhere.* The rules do not vary by platform. They are listed as stable on:

- Claude API
- Amazon Bedrock
- Amazon Bedrock (bedrock-runtime)
- Claude Platform on AWS
- Claude Models on Google Cloud (Anthropic managed)
- Claude Models on Google Cloud (Google managed)
- Microsoft Foundry

*Models covered.*

| Family | Supported model IDs |
| --- | --- |
| Haiku | `claude-haiku-5-5` |
| Sonnet | `claude-sonnet-5-5`, `claude-sonnet-5-6` |
| Opus | `claude-opus-5`, `claude-opus-5-5`, `claude-opus-5-6` |
| Fable | `claude-fable-5`, `claude-fable-5-1`, `claude-fable-5-2` |
| Mythos | `claude-mythos-5`, `claude-mythos-5-1`, `claude-mythos-5-2` |

*No surcharge line.* Do not add a "refusal fee" or "fallback fee" to any cost model, because neither exists. A billed refusal is priced like any request on the model that ran it, and a retry is priced at the rates of the model that receives it.

*What varies.* Whether a given refusal is billed turns on timing and category. Timing means before any output or partway through the response. The category is the value in `stop_details.category`, and it makes a difference only for refusals that arrive before output. The billed categories can change, so treat that list as data and the platform as irrelevant to the decision.